Ski season is over, so the developer of a resort's trip-report generator blocks live requests to Claude in the AWS policy. The next morning, the nightly bulk job has still been submitted.

Claude Platform on AWS treats the two kinds of model call as separate IAM actions. `CreateInference` authorizes `POST /v1/messages`, and `CreateBatchInference` authorizes `POST /v1/messages/batches`. Denying one does not block the other, so preventing all model calls takes a deny on both:

```json
{
  "Version": "2012-10-17",
  "Statement": [
    {
      "Effect": "Deny",
      "Action": [
        "aws-external-anthropic:CreateInference",
        "aws-external-anthropic:CreateBatchInference"
      ],
      "Resource": "arn:aws:aws-external-anthropic:us-west-2:123456789012:workspace/wrkspc_01AbCdEf23GhIj"
    }
  ]
}
```

The `Resource` here limits the block to the resort app's workspace. A Deny-only policy grants no permissions on its own, so it sits alongside the role's Allow policy, such as `AnthropicInferenceAccess`.